The quickest smoke test for a freshly issued credential is one terminal command. A sysadmin at a landscaping franchise wants to confirm that the company's recently changed claude.ai chats can be listed before handing the job to a scheduler.

For a Claude Enterprise organization, that command calls the Compliance API chat list. Two headers go with it: `x-api-key`, carrying a Compliance Access Key that has the `read:compliance_user_data` scope, and `anthropic-version: 2026-10-21`. The filters are query parameters, which curl can send with `-G` and `--data-urlencode`.

```bash
curl --fail-with-body -sS -G \
  "https://api.anthropic.com/v1/compliance/apps/chats" \
  -H "x-api-key: $ANTHROPIC_COMPLIANCE_ACCESS_KEY" \
  -H "anthropic-version: 2026-10-21" \
  --data-urlencode "order_by=updated_at" \
  --data-urlencode "updated_at.gte=2025-06-01T00:00:00Z" \
  --data-urlencode "limit=100"
```

No `user_ids[]` value is present, so the query is organization-wide. It sorts by last update time, keeps chats updated on or after June 1, 2025, and sets the page limit to 100.